A graduate student in ecology asks Claude Code to repair her data-cleaning script and gets a disappointing result. She has two settings she could turn up, the model and the effort level, and she does not want to raise both blindly and pay more than needed.

Anthropic's webinar "Maximizing Value from Claude Code" treats these as two dials and gives a simple heuristic for each: "didn't know enough → larger model; didn't try hard enough → higher effort."

Her first job, then, is to diagnose the failure. If the answer shows that the model lacked the knowledge the problem required, the heuristic points her to a larger model. If the answer shows that the model had what it needed but did not try hard enough, the heuristic points her to a higher effort level. Each kind of shortfall maps to one dial, so she changes the one that matches what went wrong.